A meeting-notes product summarizes calls with Claude. Its founder wants summaries "shorter, but not at the cost of completeness," so the developer fails anything over 200 words. A thorough 205-word summary now scores the same as a rambling 900-word one.

The founder's wish is a tradeoff, and in an eval for a Claude app a tradeoff calls for a continuous measure rather than a hard pass/fail cutoff. The eval can report each summary's length as a number next to its quality grade, which lets the team see how completeness changes as summaries shrink.

The reason is that information is lost in only one direction. A threshold can always be applied later to recorded numbers, at 200 words or anywhere else. A binary grade throws away the shape of the tradeoff.